# How a Session Budget Pauses Work in Claude Managed Agents

In Claude Managed Agents (beta, under `client.beta.sessions` in the SDKs), a session can be created with a budget, which is a cap on its list cost. The platform enforces the cap with a check that runs ahead of each model request. If the list cost consumed so far has reached the cap, the thread that was about to make the request is paused. The session does not terminate. It goes idle and reports `stop_reason: budget_reached`, so spending halts while the work remains available to continue later.

A client reading the session's Server-Sent Events stream at `GET /v1/sessions/{id}/events/stream` sees the pause as a fixed sequence:

| Order | Event | Content |
|---|---|---|
| 1 | `session.thread_status_idle` | One per thread as it pauses, with `stop_reason: budget_reached` |
| 2 | `session.usage` | A snapshot of cumulative usage and tracked list cost |
| 3 | `session.status_idle` | The session-level idle, with `stop_reason: budget_reached` |

The second and third events are always adjacent. When the budget idle arrives, the event directly before it is `session.usage`, which gives a stream reader the cost of the work that hit the cap without a separate fetch.

Thread-level events are an unreliable signal for the pause. A thread's last request can push the cost over the cap and also complete that thread's turn. Such a thread reports `stop_reason: end_turn`, even though the session as a whole reports `budget_reached`. Code that detects a budget pause should therefore read the `stop_reason` on `session.status_idle` rather than the values on the thread events.